The `--on-work` script passed to `ant beta:worker poll` is invoked for each work item in a self-hosted Claude Managed Agents environment, which makes it the place to spin up a fresh container per session. The poller runs on the host, and each container uses a different `ant` CLI command as its entrypoint:

```sh
# host
ant beta:worker poll --environment-id env_... --on-work ./spawn-container.sh

# container entrypoint
ant beta:worker run --workdir /workspace
```

If the session needs memory stores, the container runs the SDK worker as its entrypoint instead of `ant beta:worker run`.